Leaving a Claude API application as it is can be the correct conclusion of latency work. If the findings support no change, the user is told so in plain terms. Likewise, a timing difference that falls inside the noise is reported as undecidable instead of being presented as a gain. The claude-api skill's `/claude-api latency-optimize` workflow words these two outcomes as "no changes recommended" and "can't tell", and treats each as a legitimate result.